While testing a survey-analysis app, Jonah saw his chat renderer throw an exception on a piece of Claude's reply that had no text in it, only an identifier. He was about to file it as a malformed response.

It was a valid content block of the Claude Messages API. A `container_upload` block in the response `content` represents a file uploaded to the container, and it carries that file's `file_id`. It has just those two fields, `type` and `file_id`. Details of the container itself, such as its `id` and `expires_at`, are in the message's top-level `container` field, which is non-null when a container tool such as code execution was used.

Jonah's Python renderer now handles the block, given the parsed response `message`:

```python
for block in message["content"]:
    if block["type"] == "text":
        print(block["text"])
    elif block["type"] == "container_upload":
        print("uploaded file:", block["file_id"])
```